Priya is a backend developer at a trade-show company, and she has been asked to connect the firm's booking system to Zoom Events. Before registering the app she wants to know which permissions exist and which API calls each one unlocks.

The Zoom plugin in Anthropic's knowledge-work-plugins GitHub repository, under `partner-built/zoom-plugin`, ships a reference file for this: `skills/oauth/references/classic-scopes.md`. It lists Zoom's classic OAuth scopes, the named permissions an app requests, each with a short description and, where listed, its associated APIs. The file gives developers.zoom.us/docs/integrations/oauth-scopes/ as where the list comes from.

Priya goes to the Zoom Events group. There she finds scopes for exhibitors, files, hubs, registrants, reports, sessions, speakers and ticket types, along with others such as access links, tickets and on-demand video channels.